When an agent in an Agent SDK workshop breakout (`anthropics/agent-sdk-workshop`, Python) has to cite internal docs, it needs a way to search for material and read it. The workshop keeps that material in `knowledge_base.json` and `documents.json`, and gives access through the pre-built tools `search_knowledge_base` and `read_document`. Both tools are grouped in the tool category called `knowledge`, which goes in the `TOOL_CATEGORIES` list of the breakout's `config.py`.

```python
TOOL_CATEGORIES = ["knowledge"]
```